Before committing or sharing an MCP Inspector v2 configuration, check whether any server sends an API key or a static `Authorization` value in a header. The Inspector, a developer tool for Model Context Protocol servers, moves credentials out of `mcp.json`, `client.json` and `oauth.json` and stores them as secrets so those files do not leak them. It makes no such move for `headers`, whose contents stay verbatim in `mcp.json`.